Claude Code runs on several surfaces: the terminal CLI (command-line interface), IDE extensions for VS Code and JetBrains, a desktop app, and the web. A Claude subscription works with every one of them. Three surfaces accept other kinds of access as well: the Terminal CLI, VS Code, and JetBrains also support an Anthropic Console account and third-party providers.